**How to put only part of your Claude Platform traffic on Enterprise Frontier Safeguards**

Enterprise Frontier Safeguards (EFS, in beta) is Zero Data Retention for eligible organizations that use Claude's most capable models. On Claude Platform it covers all requests in a workspace once it takes effect there, so the way to apply it selectively is to use more than one workspace.

1. **Get access.** If the Programs page in the Claude Console doesn't list Enterprise Frontier Safeguards, apply for it. After Anthropic confirms eligibility, an Organization Admin accepts the terms on that page. The EFS and Enterprise Data Controls terms come as a pair on Claude Platform, so this acceptance gives your organization both. On Claude Platform, accepting gives EFS access only to organizations that don't process protected health information (PHI).
2. **Sort your traffic.** List which applications should run under EFS and which should not.
3. **Create a workspace for the EFS traffic.** Adding it changes nothing about the workspaces you already have, and their Developer API keys stay as they were.
4. **Provide a bucket.** EFS requires customer-owned storage, which keeps your Sealed Safety Data (encrypted prompts, responses and model reasoning) in your own cloud account. Your cloud provider bills you for it as usual.
5. **Point the chosen applications at the new workspace.** A request's workspace is set by the Developer API key or workspace ID that it carries. Switch the applications from step 2 to the new workspace's key or ID, and leave the others on their current keys.